**Why browser calls run sequentially**

Text can only be typed into a search field once that field has been clicked, and Enter only submits after the text is there. When a Messages API response from Claude's browser use tool (`browser_toolset_20260801`) contains `left_click` on `ref_3`, then `type` with `{"text": "install"}`, then `key` with `{"text": "Enter"}`, your code must therefore execute them in the order given. An application that already handles parallel tool use will recognize the response shape, but it must not start these calls concurrently. A turn of several browser member calls like this is called a batch action.